**`comments_status`: `requires_organization_key`**

`requires_organization_key` is a `comments_status` value in the Claude Compliance API's security posture response. It means that the API key was not created in the organization being read, for example because it was created for the parent organization. No attestation comment is read, so every `comment` is null. `attested_by` is unaffected and is returned as it is to a key created in the organization. Retrying does not help, since only a key created in the organization can read its comments. The value also does not say whether the endpoint returns comments for that organization.